A home-renovation estimator runs Claude Sonnet 5.5 in a tool loop. After each tool result, the loop's code adds a line with remaining tokens and a repeat of house-style rules. The model has begun remarking on suspicious text in its tool results.

Claude Sonnet 5.5 is trained to resist prompt injection, malicious instructions arriving through content it reads, and text that lands right after tool results can set off a misread. Three sources can do this: a token countdown added after every tool result, user messages sent while a multistep turn is underway, and instructions or context the harness adds at every step. Countdowns and per-step instructions can appear on every tool call, and this estimator has both. An occasional one-turn reminder, such as a nudge to report progress, shows up far less often. If such a reminder draws the reaction, send it less often.